**Is there anything in the Claude marketplace for people who build with SAPUI5 or OpenUI5?**

Yes. The Claude marketplace lists a plugin named UI5, at claude.com/marketplace/plugins/ui5. Its listing describes it as a "SAPUI5 / OpenUI5 plugin for coding agents" and, in a second description, as a "SAPUI5 / OpenUI5 plugin for Claude," so it is meant for development work on either framework with Claude or a coding agent doing the work. The name UI5 covers both SAPUI5 and OpenUI5. The marketplace page shows an install option, a link to view the plugin's source, and an install count, which stood at 1,853 when the listing was captured.